**The `slack_user` sender type**

`slack_user` is a `sender` type on a `poll_event` delivery, the object that describes an event delivered to a remote session in the Claude Compliance API transcript. It stands for a Slack user account. That account is usually a person, but an app's bot user has one too, so the type alone does not establish that a human sent the event. On an edit or deletion, the sender is the message's author. The `user_id` field holds the account's Slack user ID.

```json
"sender": {
  "type": "slack_user",
  "user_id": "user_id"
}
```